`foundry.NewClient` has a single parameter, a `foundry.ClientConfig`, and builds the Anthropic Go SDK's Microsoft Foundry client. No `ctx` is passed, which sets `foundry.NewClient(cfg)` apart from the beta constructors `anthropicaws.NewClient(ctx, cfg)` and `googlecloud.NewClient(ctx, cfg)`. On the config, `Resource` names the resource, and authentication comes from `APIKey` or, for Microsoft Entra ID, `AzureADTokenProvider`. The environment variables `ANTHROPIC_FOUNDRY_API_KEY` and `ANTHROPIC_FOUNDRY_RESOURCE` can be set instead.

```go
import "github.com/anthropics/anthropic-sdk-go/v2/foundry"
```